One job in an overnight batch of translation reviews keeps returning to the queue, failing identically at each attempt with not a word generated. The pipeline calls Claude Fable 5.2 on the Messages API with the beta header `thinking-binding-controls-2026-08-01` and `thinking.block_binding.prefix_mismatch_behavior` set to `"error"`, and it shortened earlier turns before resending the history.

Under preserved thinking, a `thinking` block must match the system prompt, tools and messages that came before it. A request that fails this prefix check in `error` mode is rejected with a 400 before any output, and retrying the same body fails the same way. The queue should stop resubmitting the job unchanged. The error text names two changes to the request: remove the block, or set the field to `"drop_block"`, which loses the reasoning after the edit point. Leaving already-sent turns unedited avoids the failure.